**I thought Anthropic's Admin API auto-paginated. My Python colleague gets every member from one loop, so why does curl stop after a handful?**

The automatic paging your colleague sees comes from the Python SDK, whose iterator requests additional pages behind the scenes. With curl, nothing does that work for you. This request returns exactly one page of organization members:

```
GET https://api.anthropic.com/v1/organizations/users?limit=10
```

Every further page needs a request of its own. The endpoint uses cursor pagination, as described in the Admin API reference, so your script has to follow the cursor from page to page until none remain. If you'd prefer not to write that loop, the SDKs have auto-paging helpers, such as `for await` in TypeScript or `.autoPager()` in Java.